**At what point can the general customer base link to my Linked billing app, and can I flip that switch early?**

*I'd like to open it up for a soft launch while Anthropic is still looking at it.*

You can't open it early. Linked billing, a beta feature on the Claude API, ties access to whether the app is live. Until then, the **Who can link** setting in the Claude Console reads **Test users only** and you can't change it, so only people named on that app's **Test users** list can link their organizations. Once the app's status on the OAuth apps page is **Active**, the app is live and any eligible customer can link to it. A soft launch before that point is limited to the people on the list.